**My skill has instructions and some helper scripts. I planned to put them under `docs/` and `scripts/` as separate top-level paths in `anthropic_skill`. Any rules on layout?**

Yes, and that layout breaks one of them. The Anthropic Terraform provider sets three requirements for the `path` values in an `anthropic_skill` resource's `file` blocks. All paths begin with one shared top-level folder. `SKILL.md` sits directly inside that folder, not deeper. The folder's name equals the `name` in the frontmatter of `SKILL.md`.

If the frontmatter `name` is `report-builder`, every path starts with `report-builder/`:

```hcl
file {
  path   = "report-builder/SKILL.md"
  source = "files/SKILL.md"
}

file {
  path   = "report-builder/build.py"
  source = "files/build.py"
}
```

Two top-level folders, or a folder called anything other than `report-builder`, would not meet these requirements.